Seeing a 2 beside `processing` and a 0 beside each of `succeeded`, `errored`, `canceled` and `expired` is what to expect after submitting a two-request batch to Claude. Those five numbers summarize the batch by request state, with none of the requests having reached an outcome yet. The Message Batches API, which processes Messages requests asynchronously, groups the tallies in one object on the Message Batch, named `request_counts`.